While reviewing notes in a family law matter, a clinic student realizes that a key part of her client's position is weaker than everyone thought. An update letter is due, and she hopes the drafting tool will work out whether and how to break the news.

It is not meant to. The `status` skill of the legal-clinic plugin, in Anthropic's claude-for-legal repository, states that it does not decide what to tell the client, especially on bad news or case weaknesses. Its reasoning is that "Status updates are status, not strategic advice."

The skill lays out an order instead. The student and the professor talk it through first, and then the student has the conversation with the client. She can still run `/legal-clinic:status client` for a letter covering what happened, what is next, what the client needs to do and how to reach the clinic.